An Owner setting up Claude Enterprise Inference hooks wants verdicts from the AI security server without any deny taking effect, and later wants denies to count. Traffic depends on **Enforce verdicts**, which must be turned on before prompts reach the server. The effect of a deny depends on a choice under **Failure handling**. With enforcement on, **Allow the request** or **Block the request** makes a deny block the request, so selecting either one ends the trial. The third **Mode** option, used for the trial itself, is **Shadow mode**.